Marek runs the backend of a crossword-hint service. His requests reach Claude through Amazon Bedrock's `bedrock-runtime` endpoint, the one that serves the `InvokeModel` and `Converse` APIs. His bookmarks folder for costs held nothing but AWS pages, and he wanted to see how the company that makes the model describes pricing for this route.

Anthropic's reference is called "Cloud platform pricing", and it is part of the Claude Platform documentation. It carries Anthropic's side of the pricing details for Claude used through Amazon Bedrock. Marek opens the Claude Platform documentation, goes to "Cloud platform pricing", and saves it in the same folder.

His existing bookmarks stay useful, since AWS publishes its own material in the Amazon Bedrock pricing page and the Bedrock pricing guide. "Cloud platform pricing" is the one among these three references that comes from Anthropic.